**Word work and exit tickets in Lesson Type A of `k12-lesson-plan-creation`**

Lesson Type A, the K–2 Phonics/Decoding lesson of the Claude for Teachers skill `k12-lesson-plan-creation`, sets student-page word work in big type that a child points to and reads, never as paragraph runs of words. In the Word path this is a `display: "large"` table. Word lists contain only the target pattern plus graphemes already taught. On the exit ticket, the child reads 3–4 target-pattern words aloud to the teacher, with one contrast word included, such as short-a among a_e. The teacher speaks dictation words, which are never printed on the child's ticket.